**Which account to sign in with**

An engineering manager is rolling out a terminal-based AI coding tool and finds that people pay for Claude in different ways. One has a personal subscription, one buys API credits in advance, and a partner team gets its models through a cloud vendor. She wants to know who can sign in.

Claude Code accepts four account types for login:

- **Claude Pro, Max, Ultra, Team or Enterprise**, which is the recommended option.
- **Claude Console**, which is API access with pre-paid credits.
- **Enterprise cloud providers**: Amazon Bedrock, Google Cloud's Agent Platform or Microsoft Foundry.
- **A self-hosted Claude apps gateway**, if the organization runs one.

Her subscriber qualifies with Pro, Max or Ultra, the credit buyer uses Claude Console, and the partner team qualifies if its vendor is one of the three listed.